# Failure map: sorting Java structured outputs errors by who raises them

When structured outputs code in the Claude Java SDK breaks, the quickest first question is which component complained. Structured outputs send Claude a JSON schema that the SDK derives from a Java class, then turn the JSON reply into an instance of that class. Three components can object along the way.

**The SDK, before any network traffic.** Calling `outputConfig(Class<T>)` validates the derived schema on your machine, and no request is involved. Because the Java SDK does not transform schemas as most SDK helpers do, a constraint outside the supported JSON Schema subset is rejected at this point. An old SDK version is another possible cause, since outdated local validation might refuse a schema that the API would accept.

**The API, on receiving the request.** Remote validation is a second check, performed by the Claude API on the JSON schema it receives. A schema built in Java is therefore examined twice by default, once on each side.

**The deserializer, after the response.** The SDK hands the JSON to the Jackson Databind library (`com.fasterxml.jackson.databind`). Jackson can't create instances of non-static inner classes, so look at how the class is declared:

```java
// Jackson can't instantiate this as an inner class
class BookList {
    public List<String> books;
}

// Works as a nested class
static class BookList {
    public List<String> books;
}
```

Moving the class to the top level also solves it.

An error in converting the response to a class instance carries the JSON response in its message, which helps with diagnosis. Where responses might include sensitive information, avoid logging it directly, or strip the sensitive details out of the message.